**Commenting and replying in Notion through the API**

Replying to an existing Notion comment thread means sending `{discussion_id, rich_text}`, whereas commenting on a page means sending `{parent:{page_id}, rich_text}`. Either body needs the "comment" capability and goes to `POST /comments`. Reading what has been said on a block works only when `block_id` is supplied, since the notion plugin's notion-api reference in anthropics/claude-tag-plugins marks that parameter as required for `GET /comments`.